Marta runs a small catering business and keeps her event jobs, menus and hours in ClickUp. She would rather type a sentence such as "find the wedding job for Saturday and leave a note about the cake" than click through menus between deliveries.

The ClickUp plugin, listed in the Claude marketplace on claude.com, is built for requests phrased this way. Its listing describes it as follows: "Search, create, and retrieve tasks and documents, add comments, and track time through natural language commands." Natural language commands are ordinary written requests like Marta's. Her sentence combines two of the listed abilities, searching tasks and adding comments, and the same plugin also covers creating and retrieving tasks and documents and tracking time. To get it, Marta opens the plugin's marketplace page and uses its "Add to Claude" link.